**Status memo: preserved thinking audit of the data-analysis agent**

*Target:* Claude Fable 5.2 on the Claude API. That model has preserved thinking, meaning a replayed `thinking` block is valid only if `system`, the set of `tools` and the earlier messages match what was sent when it was produced.

*Done so far.* We ran `prefix_diff.py` in its source-code mode:

```text
python3 shared/preserved-thinking-migration/prefix_diff.py --scan path/to/repo
```

It prints `file:line` leads grouped by cause. The causes include a sliced messages array, a tool list mutated after session start, an opening message rebuilt from state, tool results trimmed after the fact, media caps and URL re-signing. We got six leads.

*What we are not claiming.* None of the six is a finding yet. They are regex matches, and each stays out of the report until the pair diff (a comparison of consecutive captured requests) or the API's response confirms it. Zero leads would not have cleared us either, because code can make an edit in wording that the patterns do not recognize. The pair diff is the instrument, and the scan output is a reading list.

*Still required.* The scan was optional. The manual read is mandatory regardless of the scan result, and it has nine headings: prompt assembly, tool declaration, history management, injection, modes, tools listed in the prompt, persistence and resume, thinking handling, and sessions.

*First concern.* Under tool declaration, our `tools` array is assembled from whichever MCP servers are connected, then filtered by permissions and a feature flag. Plugins would pose the same risk. Any of these can make request 2 differ from request 1. We also need to check whether a description or schema is rendered with a dynamic value.